**Two URL variables in commerce-agents**

Pointing all three commerce-agents runtime paths at a gateway takes two different variables. `ANTHROPIC_BASE_URL` covers the Messages API and Agent SDK paths. Deployment to Managed Agents looks at `ANTHROPIC_API_URL` and falls back to `https://api.anthropic.com` when it is unset, taking its key from `ANTHROPIC_API_KEY`. In Anthropic's repository, the file that reads those last two variables is `scripts/deploy_managed_agent.sh`.

```bash
ANTHROPIC_API_URL=https://llm-gateway.internal.example \
  scripts/deploy_managed_agent.sh shopping-agent/managed-agents/shopping-agent
```